**External quickstart verification constraint (Zoom React Native Video SDK)**

The "External quickstart verification constraint" is the sixth item in the "Deprecated and Contradictions" notes for the React Native Video SDK in the partner-built Zoom plugin for Claude. It warns that direct remote verification of the quickstart can fail in restricted DNS or network environments. The recommended action is to prioritize the local package plus the crawled docs and reference as the baseline, and to verify the quickstart when network is available.